A crossword-generating service produces huge numbers of model replies, and its developer has been planning a nightly job to purge the bookkeeping entry that the server saves for each one. Nobody ever looks them up.

Self-hosted Claude Managed Agents has a setting for this. These model-reply records, kept 45 days by default, let an administrator find the session and people behind a reply. To stop them, follow this order:

1. Upgrade every server to the latest release. An earlier release fails to start with the setting.
2. Set `store.model_request_retention_days` to `0`.
3. Restart the servers.

Existing records are then permanently deleted from the database, usually within 2 hours of the last restart. Database backups keep their copies. From then on, the server can't find the session behind a reply, so he should be sure that no one needs the lookup.